**Q: Can I ask the Compliance API for only the messages in a chat from a certain time window, or do I have to fetch everything and filter it myself?**

The endpoint can filter for you. Get chat messages (`GET /v1/compliance/apps/chats/{claude_chat_id}/messages`) in the Claude Compliance API accepts two optional query objects: `created_at`, which filters on when messages were created, and `updated_at`, which filters on when they were updated. Each object has the same four optional fields:

- `gt`: after the given time
- `gte`: at or after the given time
- `lt`: before the given time
- `lte`: at or before the given time

All values are date-times in RFC 3339 format. Choose `gte` or `lte` when a message falling exactly on the boundary should be included, and `gt` or `lt` when it should not.